The staff page of Luis's auto repair shop shows eight smiling faces, but three of those mechanics left last year. He wonders whether an assistant reading the page will decide that he employs eight people.

In Anthropic's Small Business plugin, the onboarding skill smb-onboard limits what such evidence can do. Its website-research instructions have Claude note team size signals, namely staff photos, an "our team" section and the count of locations, but only as a cross-check on the answer the owner gives in the onboarding interview. They are never a replacement for that answer. So Luis is still the one who states how many people work at the shop, and the eight photos are only something to compare with what he says. The same instructions acknowledge that sites go stale.